**ROUGE scores in legal summarization with Claude**

ROUGE is one of the metrics for evaluating legal summaries generated with the Claude API. It measures how much a generated summary overlaps with a reference summary that an expert created. Recall is its primary focus, which makes ROUGE useful for evaluating content coverage. Using it requires an expert-written reference for the document being tested, such as a legal expert's summary of a sublease agreement to set beside the summary that Claude produced.